**Form mode elicitation and sensitive information**

Form mode is the Model Context Protocol (MCP) elicitation mode in which a server requests structured data from the user through the client, with a JSON schema to validate the response. In MCP version 2026-07-28, servers MUST NOT request sensitive information such as passwords or API keys this way. Sensitive here means secrets and credentials that grant access or authorize transactions. General contact details such as a name, email address or username are not categorically prohibited in form mode.